Model-by-model testing belongs in the authoring of any Agent Skill, since a Skill is an addition to a model and its effectiveness rests on the model underneath. The author runs the Skill on every model planned for it and asks one question per model. For Claude Haiku, which is fast and economical, the question is whether the guidance is sufficient. For the balanced Claude Sonnet, it is whether the Skill is clear and efficient. For Claude Opus, with its powerful reasoning, it is whether the Skill avoids over-explaining.